**When a hillclimb score looks odd, I want to see the conversation and the rendered output for that exact run. What should my adapter save?**

Fill in three optional fields on that run's `RepResult` in `state.json` (hillclimb schema v2). `transcript` takes a `Turn[]`, the list of conversation turns, each with a `role` and `content`. `attachment` is a single string: a relative path to a screenshot of this rep's output. `model` is the id of the model that produced the rep, and it should be read from the response itself. Only `scores` is mandatory alongside them.

```json
{
  "scores": { "layout": 7 },
  "attachment": "shots/case-12-v1-rep0.png",
  "transcript": [
    { "role": "user", "content": "Build a pricing table." },
    { "role": "assistant", "content": "Here is the table..." }
  ]
}
```